A records manager at an architecture practice looks after years of project files. Staff struggle to find documents, and filling in descriptive details for each file by hand takes too long. He would like to see how a company has applied an AI model to work of this sort before he proposes anything to the partners.

Box is one such company. The Anthropic and Box webinar "AI agents in the Enterprise: Leadership lessons and demos from Box and Anthropic" covered how Box was using Claude to power enterprise AI agents across use cases such as metadata extraction and search. Both match his problems: metadata extraction means pulling descriptive details out of content, and search concerns finding it. The two were given as examples ("metadata extraction, search, and more"). He can view the session on demand on claude.com.